**Q: I added up the per-team rows from our Claude Enterprise cost report and got more than the ungrouped total. Are we being double-counted somewhere?**

The team rows overlap by design. Grouping the legacy per-user cost report (`GET /v1/organizations/analytics/user_cost_report`) by `rbac_group_id` uses any-membership semantics: a user in several RBAC groups (teams) contributes their full usage to each of those groups' rows. The named-group rows can therefore add up to more than the organization total. For the true total, run the same query without `group_by[]`.

A null `rbac_group_id` is the single unassigned row, covering users who were in no group on that UTC day. The report requires a Claude Enterprise plan and an API key with the `read:analytics` scope.